Before switching a team from pay-as-you-go Claude Code billing to subscriptions, it helps to know how much capacity people need and how many would exceed the Pro tier limit. One approach averages monthly token consumption per user from the `claude_code.token.usage` metric into `avgTokensPerUserPerMonth`, then computes `usersExceedingProTier = count(users where avgTokensPerUserPerMonth > proTierLimit)`. That pseudocode is part of the subscription analysis in "A quickstart to measuring the return on your Claude Code investment", Kashyap Coimbatore Murali's guide in Anthropic's claude-code-monitoring-guide repository.